When picking a scope for a Zoom Events call on attendee actions, co-editors, emails, event access links, events or exhibitors, expect a pair of listed strings per endpoint. One ends at the resource name, such as `zoom_events:read:event`, while its variant adds an `:admin` suffix, giving `zoom_events:read:event:admin`. This base-plus-admin pairing appears throughout those six endpoint groups in `granular-scopes.md`, the granular OAuth scopes reference in the oauth skill of the Zoom plugin for Claude.